**Q: Our engineers want Claude in Slack to know our runbooks, and sales wants it to know where an account stands. Which tools cover those two asks?**

Those map to two Claude Tag connector categories. A connector is a credential that lets Claude act in a tool from Slack channels, and read access is the recommendation for both categories.

For the engineers, connect knowledge and docs tools such as Google Drive, Notion or Confluence. Claude's answers are then grounded in your design docs, runbooks and prior decisions.

For sales, connect go-to-market tools such as HubSpot, Gong or Salesforce. They give Claude pipeline and customer state, which it uses to answer account questions.